**My coworker and I both have the `developer` role on our self-hosted Claude Managed Agents server. She built an agent yesterday and it isn't in my console. Bug?**

That is the expected behavior. Your role determines what the console shows, just as it does in the API.

With the `developer` or `user` role, you see every environment on the server. For agents, sessions, vaults, memory stores, and skills, you see only what you created under your own sign-in. Your coworker's agent was created under hers, so it shows up for her and not for you, even though you both see the same environments. Administrators see everything on the server, her agent included.